A dental-lab order tracker has an agent for Claude Managed Agents (beta) whose three tools are listed in `lab-agent.yaml`. To try a fourth tool without editing the file, the developer runs:

```sh
ant beta:agents create \
  --tool '{type: custom, name: search_docs, description: Search the docs, input_schema: {type: object, properties: {query: {type: string}}}}' \
  < lab-agent.yaml
```

The request carries only `search_docs`. In Anthropic's `ant` CLI, repeatable flags (`--tool`, `--event`, `--message`) append one element each, but only to the array that the flags themselves build. As soon as such a flag appears, it replaces the matching array in the stdin body entirely, so the three tools from the file are dropped.

To get all four, he either adds the new entry to the `tools:` list in the YAML and passes no `--tool`, or passes four `--tool` flags.